**Half our traffic goes to the Claude API and half through Bedrock. Can one retirement calendar cover both?**

Keep separate dates for each. Amazon Bedrock is a partner-operated platform, and on such platforms the partner sets the lifecycle dates. A Claude model's deprecation and retirement dates on Bedrock can therefore differ from the Claude API schedule.

For the Bedrock half, get the current retirement date of each model from Amazon Bedrock's model lifecycle page. Start with any model that Anthropic's Bedrock table marks as deprecated: Claude Opus 4.5, Claude Opus 4.1 and Claude Sonnet 4.5. Anthropic's model deprecations page defines the lifecycle terms Deprecated and Retired.